**The `--protocol-era` flag of the MCP Inspector CLI and TUI**

`--protocol-era` overrides a server's protocol era, meaning whether the MCP Inspector connects under legacy MCP (before the 2026-07-28 revision), modern MCP (as of it), or by automatic probing. Both the CLI and the TUI accept it:

```
--protocol-era <legacy|auto|modern>
```

Without the flag, the CLI and TUI take the era from the `protocolEra` field of the catalog or config file. The override lasts for a single run only.